**Q: Can I see Claude's thinking in OpenTelemetry traces? It appears for our Messages API calls but never for our Managed Agents sessions.**

What you describe is the intended behavior. In the message attributes of Claude API and Anthropic SDK spans, a `thinking` content block is converted to a `reasoning` part, its equivalent in the OpenTelemetry GenAI conventions. The `thinking` block's signature is left out of that part.

Claude Managed Agents spans have no `reasoning` parts at all. The `agent.thinking` event doesn't include the thinking content, so there is nothing to put on the span. Remember also that attributes tagged Content are present only on spans with Full content.